**Is the migration grant key spelled the same on Kubernetes and Compose?**

*We test self-hosted Claude Managed Agents on Docker Compose and run production on Kubernetes. Both use one database role for migrations and another for the servers.*

The key and the file both differ. On Kubernetes, set `migrate.grantTo` in the server values file. On Docker Compose, set `store.migrate_grant_to` in `compose.config.yaml`. The value has the same meaning in both places: the role that your servers use. A separate migration role makes this a step in every upgrade, because the servers need privileges on new tables in order to start. Make the change in the new release's files only, while the old release is still running.